A seller with no tools connected can still get work done by uploading files. A pipeline export, a transcript or a list of accounts gives a skill its material. Where a team does have connections in place, the same plugin draws on the CRM, email, calendar, chat and call recorder already in use. Both ways of working are supported by the Sales plugin that Anthropic publishes in anthropics/knowledge-work-plugins.